**Three mistaken beliefs about Claude citations, corrected**

Claude's citations feature links the claims in an answer to passages in documents that the request supplies. It is reached through the Messages API. Developers sometimes assume limits that the feature does not have.

**"It only works when calling Anthropic directly."** The Claude API is one of seven platforms with citation support. The other six are Microsoft Foundry, two Claude Models on Google Cloud offerings (Anthropic managed and Google managed), and three AWS options: Claude Platform on AWS, Amazon Bedrock and Amazon Bedrock (bedrock-runtime). The feature is stable on all seven.

**"Cloud platforms support it on fewer models."** Model coverage is the same across them. A team on Microsoft Foundry can request citations through the Messages API with all models. So can a team on AWS, whichever of the three options it uses. Someone moving from Amazon Bedrock (bedrock-runtime) to Claude Platform on AWS, for example, finds citations listed for all models on both sides.

**"Turning on citations rules out HIPAA readiness."** The feature is listed as eligible for HIPAA readiness, and `/v1/messages` is the applicable endpoint. The zero data retention status is a separate entry with its own condition: citations are eligible there too, but restrictions apply to Covered Models, a category that Anthropic defines.

One limit is real. Claude Managed Agents does not provide citations, so the broad platform and model support described here refers to Messages API requests.